**Q: I figured the quickest way to get rid of Claude Approvals is to uninstall the Claude GitHub App. Any reason not to?**

Yes, uninstalling first causes trouble. Claude Approvals is the pull request check that reports who still has to approve. If you uninstall or suspend the Claude GitHub App, or unlink your GitHub organization, while Approvals is still on, a required **Claude Approvals** check can block merges. GitHub can also continue to count the approving reviews that Claude left on open pull requests.

Turn off Approvals first. That means checking how GitHub treats stale approvals, removing the check from your required checks, turning Approvals off at the scope you want, and dismissing Claude's approving reviews. Suspend, uninstall or unlink only after that.